For developers on Claude Models on Google Cloud (Google managed), the offering that Google operates as part of Google Cloud's Agent Platform, the page named "Anthropic Claude models on Agent Platform" settles two lookups. It shows which Claude models each region offers, and it gives the retirement dates for those models. The same page also holds the setup steps for a Google Cloud project that can use Agent Platform. It belongs to Google Cloud's documentation and lives at https://docs.cloud.google.com/gemini-enterprise-agent-platform/models/partner-models/claude.